Which containers are supposed to keep running, and how are they launched? An on-call engineer at a car-wash chain needs the answer after inheriting the link between claude.ai and the membership system. In a Claude Enterprise MCP tunnel deployed with Docker Compose, the long-running services are `mcp-proxy` (the proxy) and `tunnel-client`. Their startup lines in `docker-compose.yaml` read:

```yaml
mcp-proxy:
  command: ["-config=/etc/mcp-gateway/config.yaml", "-tunnel-domain=${TUNNEL_DOMAIN:?}"]
  restart: unless-stopped

tunnel-client:
  command: ["connect", "--config=/etc/tunnel-client/config.yaml"]
  environment:
    TUNNEL_ID: ${TUNNEL_ID:?}
  restart: unless-stopped
```

The proxy receives its config path and the tunnel domain as single-dash arguments. The client runs `connect` with a double-dash `--config` and gets the tunnel's ID from the `TUNNEL_ID` environment variable. Both values come from `.env`, and both services carry the same restart policy, `unless-stopped`.